Henrik handles infrastructure for a logistics firm. He is about to host a bridge between his colleagues' chat windows and their agents, and he is trying to work out whether the bridge has to remember each conversation itself.

It does not. The MCP server quickstart for Claude Managed Agents in Anthropic's claude-quickstarts repository (`managed-agents/mcp-server-typescript`) is stateless. The only state is `session_id`, the identifier of a Managed Agents session.

The `create_session` tool returns that ID. The frontend Claude, the one the user is chatting with in Claude Desktop, Claude Code or claude.ai, holds it and passes it to every later call, such as `send_message` or `wait_for_idle`. Since the ID travels with each call, the server has nothing to keep between calls, and the conversation continues in whichever session the ID names.